A backend developer spends the morning refactoring a payments service with Claude Code in the terminal, and the conversation has grown very long. She is about to leave for lunch and wonders whether her first message afterward will force the whole history to be processed again.

Claude Code's idle compaction covers this case in the CLI. The prompt cache expires after one hour, and after that the next message would have to reprocess the entire conversation. When a long terminal conversation is left idle, Claude Code compacts it, meaning it summarizes it, before the prompt cache runs out. Her next message then doesn't have to reprocess all of it.

This applies by default to conversations of 200K tokens or more, after about 54 minutes idle. If hers qualifies, she will see a line starting with "Compacted while idle".